**Q: I read that Claude Code updates itself in the background, but my Homebrew copy has been on the same version for a while. What's wrong?**

Nothing is wrong. Background updates apply to native installations of Claude Code, while Homebrew installations do not auto-update. You need to upgrade manually, using the name of the cask you installed.

If you installed the stable `claude-code` cask:

```bash
brew upgrade claude-code
```

If you installed the `claude-code@latest` cask:

```bash
brew upgrade claude-code@latest
```

The `@latest` name refers to the release channel that the cask tracks, and it still requires the upgrade command. Running the matching command brings in the latest features and security fixes.